**One number, percent correct. Why isn't that enough for my Claude escalation detector?** The eval set mixes tickets that should escalate with tickets that shouldn't.

A set with both positives and negatives should be scored with the confusion-matrix metrics and not accuracy alone. Accuracy merges missed escalations and false alarms into one figure, so it can't tell you which error you're making. Report these three:

- **Precision:** of the tickets the app escalated, the share that deserved it.
- **Recall:** of the tickets that deserved escalation, the share the app caught.
- **Specificity:** of the tickets that shouldn't escalate, the share the app left alone.

Propose them when you agree on the grading method with the app's owner.